# Recipe: a prompt cache countdown for the Claude Code status line

This Bash script shows how long the prompt cache stays warm in Claude Code v2.1.251 or later. Claude Code runs it as the status line command, passes session JSON on stdin, and displays the printed text at the bottom of the interface.

```bash
#!/bin/bash
input=$(cat)
WARM=$(echo "$input" | jq -r '.prompt_cache.warm')
SEEN=$(echo "$input" | jq -r '.prompt_cache.caching_observed')
TTL=$(echo "$input" | jq -r '.prompt_cache.ttl // empty')
EXP=$(echo "$input" | jq -r '.prompt_cache.expires_at // empty')
COLD=$(echo "$input" | jq -r '.prompt_cache.recache_tokens_if_cold // "?"')

if [ "$SEEN" = "false" ]; then
  echo "no cache data"
elif [ "$WARM" = "true" ] && [ -n "$EXP" ]; then
  echo "warm ($TTL), $((EXP - $(date +%s)))s left, $COLD tokens if cold"
elif [ "$WARM" = "false" ]; then
  echo "not warm"
fi
```

The first branch fires when no response this session has reported cache tokens. In that case prompt caching is off, or the provider or gateway doesn't report it.

The second branch runs while the cached prefix is inside its lifetime. `ttl` names that lifetime, `"5m"` or `"1h"`, and `expires_at` marks the Unix epoch second at which the prefix goes cold. The script guards `expires_at` because it is `null` when the last response reported no cache tokens. `recache_tokens_if_cold` is how many tokens the next request re-caches should the cache be cold by then. It prints as `?` just after a compaction or a clearing of old tool results, when the field is `null` until the next request records the rewritten conversation's size.

The third branch covers more than expiry, because `warm` is also `false` when the last response reported no cache tokens, even with `caching_observed` at `true`.

For a shorter line, `warm` and `hit_ratio` give the most direct summary. To compare against Claude Code's own display, run `/usage` and read the `Prompt cache (main)` line.